Everything behind a ski-resort lift-ticket app already lives in one Google Cloud project, and its developer wants Claude to answer guest questions from that same project. Two colleagues give setup advice that seems to conflict, and both are right, because a Google Cloud project can reach Claude in two ways.

The first is Claude Models on Google Cloud (Anthropic managed), where Anthropic operates the Claude API. The second is Claude Models on Google Cloud (Google managed), where Google operates Claude models as part of Google Cloud's Agent Platform.

The developer should settle first on who operates the service, since other details follow from it. With the Anthropic managed offering, the app calls Claude API endpoints and Anthropic manages rate limits. With the Google managed offering, the app calls Agent Platform prediction endpoints and Google Cloud manages rate limits. Either offering accepts Google Cloud credentials.